`pause_turn` handling in the Claude API amounts to an append and a resend. This stop reason appears when the server-side tool loop (code execution, web search and similar) hits its iteration limit. Put the response content, unchanged, into `messages` as a new assistant message and repeat the request, as in this Python example:

```python
messages.append({"role": "assistant", "content": response.content})
response = client.messages.create(
    model="claude-opus-5-6", max_tokens=16000, messages=messages, tools=tools
)
```

Leave out any user message such as "Continue."; the API detects the trailing `server_tool_use` block and resumes automatically. Cap the number of resumes, and pass the last `container.id` as `container` once a response has one.